Claude for Teachers for schools and districts, Anthropic's free Enterprise offering for qualifying U.S. K-12 organizations, has usage limits that match those of individual Claude for Teachers accounts, at no cost. Overage billing, meaning charges for use beyond those limits, is turned off by default. It stays off unless the school or district administrators opt in.